An orchestra's identity provider tucks group names deep inside its tokens, under `org` and then `teams`. The developer of a rehearsal-scheduling agent on a self-hosted Claude Managed Agents server also needs the stage manager, who belongs to several groups, to get full control.

In an `auth.issuers` entry, `groups_claim` names the claim listing the caller's groups. It defaults to `groups`, and a name starting with `/` is a JSON Pointer into nested claims. `roles` pairs each `group` with a `role`: `admin`, `developer`, or `user`. The relevant part of the entry is:

```yaml
groups_claim: /org/teams
roles:
  - group: stage-managers
    role: admin
  - group: "section-*"
    role: user
  - group: "violin-?"
    role: user
```

A group matches exactly or as a pattern. `*` stands for any run of characters and `?` for one character. The highest matching role wins, so a stage manager who is also in `section-brass` is an `admin`.